# Questions and answers: FAQ and how-to articles in /kb-article

These answers describe two article types in the `/kb-article` skill, which belongs to the customer-support plugin in Anthropic's knowledge-work-plugins repository.

**What separates an FAQ from a how-to?**
An FAQ is a quick answer to a common question, while a how-to gives step-by-step instructions for accomplishing a task. The skill draws the line at walkthroughs: "if the answer needs a walkthrough, it's a how-to, not an FAQ".

**How is an FAQ laid out?**
Its title is the question in the customer's words. A direct answer of 1-3 sentences comes next, followed by a Details section for added context and a Related Questions section of links. The skill wants the question answered in the first sentence, and it recommends grouping related FAQs and linking between them.

**Which parts does a how-to contain?**
The title takes the form "How to [accomplish task]", and an overview states what the guide covers and when to use it. Five sections follow in order: Prerequisites, numbered Steps, Verify It Worked, Common Issues and Related Articles.

**How should individual steps be written?**
Each one starts with a verb and includes the specific path, such as "Go to Settings > Integrations > API Keys". A step also mentions what the user should see afterward, for instance "You should see a green confirmation banner".

**How does a writer confirm that the steps are right?**
The skill offers two routes: test the steps personally, or verify them with a recent ticket resolution.